# Design note: from custom-connector test to directory listing for an embedded site

Our MCP App will show our product's pages in an `<iframe>` inside its view in Claude. The connector has no Connectors Directory listing yet, so the work has two stages.

## Stable sandbox host

Claude serves a view from a sandbox host under `claudemcpcontent.com`. That host varies from one conversation to the next unless the server sets `ui.domain` on the view's `ui://` resource, so we set it from the start.

## Stage one: custom connector

We declare our origins in `frameDomains` and let Claude frame the site. The sandbox host derives from the server URL, so we compute it for the test address. We then add the server by URL as a custom connector, ask Claude to open the view while naming the connector, allow the origins, and confirm that the site renders.

Two constraints apply. Only a limited set of organizations has embedded sites for custom connectors, and not in every conversation. The test also runs in Claude on the web with the unified Claude experience, which merges chat and Cowork. A message box that asks for **Chat** or **Cowork** shows that an account doesn't have it. On Team and Enterprise plans, the **Chat and Cowork unified** setting under **Organization settings > Capabilities** belongs to an Owner or Primary Owner.

## Stage two: directory connector

Sites load only when a Verified listing allows their origins, and a Community listing blocks them. If we adopt `https://*.example.com`, Claude compares it with the listing. An equal or wider wildcard in the listing gives us all hosts below `example.com`. A narrower listing gives us just the listed origins that our wildcard includes.